Lena runs operations at an architecture firm and is deciding which automated screen tasks deserve a model that stops to reason before acting. Some jobs are a single click, while others run through several menus in design software.

In "Best practices for computer and browser use with Claude" (May 2026), which covers Claude Opus 4.6, Sonnet 4.6, Haiku 4.5 and Opus 4.7, Anthropic says thinking helps a computer use model most in four situations:

- Planning a multi-step sequence before starting, for example "I need to open Settings, navigate to Privacy, then disable tracking".
- Recovering from an unexpected UI state, such as a dialog that wasn't anticipated.
- Cross-referencing what is on screen with the task instructions.
- Completing challenging projects on professional software.

Most other actions are perceptual and mechanical. Lena can sort her tasks against these four cases to see where thinking is worth its extra tokens, latency and cost.